**We're porting a Claude API service from Python to TypeScript. Do the per-status error classes get renamed?**

The names carry over. Python keeps them in the `anthropic` package, and TypeScript exposes them as properties of `Anthropic`.

| Status | Class in both SDKs |
| --- | --- |
| 400 | `BadRequestError` |
| 401 | `AuthenticationError` |
| 403 | `PermissionDeniedError` |
| 404 | `NotFoundError` |
| 409 | `ConflictError` |
| 413 | `ContentTooLargeError` |
| 422 | `UnprocessableEntityError` |
| 429 | `RateLimitError` |
| 504 | `GatewayTimeoutError` |
| 529 | `OverloadedError` |

So `anthropic.NotFoundError` in Python becomes `Anthropic.NotFoundError` in TypeScript. Both SDKs also have `InternalServerError`, which catches every 5xx status, including 500, 504, and 529. Handle `GatewayTimeoutError` or `OverloadedError` ahead of it if you want to treat them separately.